The operations team at a hospital system already watches its software in its own monitoring tools, and an engineer named Kofi wants activity from Claude on staff computers to appear there too.

OpenTelemetry does this: it sends local Claude Code and Cowork events to the organization's own tools. Because the hospital's Enterprise organization uses the unified HIPAA configuration, Kofi has to weigh two warnings. Exported data isn't covered by the Business Associate Agreement (BAA) with Anthropic. And by default, Cowork events include prompts, responses, and tool inputs, which may contain protected health information (PHI).

The IT team can turn this content off, and it does so on each computer. Kofi should arrange that with IT for the machines running Cowork (local mode), so that this content isn't included in the exported events.